**Briefing: what Zoom Meeting SDK Web Component View covers**

Component View is the part of the Zoom Meeting SDK for Web that places a real Zoom meeting inside a container on a web page, using a client created with `ZoomMtgEmbedded.createClient()`. The partner-built Zoom plugin for Claude, in the anthropics/knowledge-work-plugins repository, documents it in the `zoom-meeting-sdk-web-component-view` skill.

**Feature coverage.** The skill marks twelve features as supported in Component View:

- Media: Audio/Video, Screen Share, Virtual Background and Gallery View
- Participation: Chat, Reactions and Raise Hand
- Meeting management: Breakout Rooms, Waiting Room and Cloud Recording
- Text: Closed Captions and Live Transcription

**Limits.** Component View supports core meeting functionality. Some features from Client View, the SDK's other web mode, may not be available in it. For anything missing, the skill's advice is to contact Zoom Developer Support and request the additional features.

**Layout.** By the skill's account, the meeting UI takes its size from the container element. A page that needs a larger meeting area at run time only has to restyle that element:

```javascript
document.getElementById('meetingSDKElement').style.width = '1200px';
document.getElementById('meetingSDKElement').style.height = '800px';
```

A separate customization setting, `isResizable`, makes the embedded video resizable:

```javascript
customize: {
  video: {
    isResizable: true
  }
}
```

A team planning a custom layout around a Zoom meeting can check its requirements against the twelve listed features first, then decide how the container's dimensions change and whether `isResizable` is set to `true`.